**Hang on. If I only upload the latest message on a Claude message thread, won't the model lose track of what we discussed earlier?**

It won't, because the trimming happens only in what you send. With message threads, a beta of the Claude Messages API, the server keeps the conversation for a short time and rebuilds it before calling the model. The model is therefore given the whole conversation, earlier turns and all.

Your response handling stays as it is too: a threaded request returns the usual Messages API message. If the server can no longer continue the thread, the continue request fails with a 404 and the code `thread_not_found`, and you then send the full conversation in a new create request.